**Spot the mistakes: a cached PDF request to Claude in Python**

A student wants to ask `claude-opus-5-6` many questions about one online PDF through the Messages API. The draft has three problems.

```python
pdf_data = httpx2.get(pdf_url, follow_redirects=True).content
content = [
    {
        "type": "document",
        "source": {
            "type": "base64",
            "media_type": "application/pdf",
            "data": pdf_data,
            "cache_control": {"type": "ephemeral"},
        },
    },
    {"type": "text", "text": "Explain the table near the middle."},
]
```

**First problem: `data` holds raw bytes.** The field expects a base64-encoded string. Run the downloaded bytes through `base64.standard_b64encode(...)`, then call `.decode("utf-8")`. A local copy is handled the same way, with `f.read()` on a file opened in `"rb"` mode as the input.

**Second problem: `cache_control` is nested too deeply.** Prompt caching improves performance on repeated queries about the same PDF. It is enabled by `"cache_control": {"type": "ephemeral"}` as a top-level field of the `document` block, a sibling of `source`.

**Third problem: the prompt doesn't identify a page.** When a question concerns a specific page, name its logical page number, the one displayed by a PDF viewer. Here the viewer shows the table on page 9.

The corrected version:

```python
import base64
import httpx2

pdf_data = base64.standard_b64encode(
    httpx2.get(pdf_url, follow_redirects=True).content
).decode("utf-8")
content = [
    {
        "type": "document",
        "source": {
            "type": "base64",
            "media_type": "application/pdf",
            "data": pdf_data,
        },
        "cache_control": {"type": "ephemeral"},
    },
    {"type": "text", "text": "Explain the table on page 9."},
]
```

This list becomes the `content` of the user message passed to `client.messages.create`.